Cache reads and writes that appear in a Claude agent session's usage, even though nobody switched caching on, are expected behavior in Managed Agents. Prompt caching, which reuses prompt prefixes to cut cost and latency, runs at all times in that product and is in beta there. The default lifetime of each cache entry is 5 minutes. Only the Messages API asks developers to opt in; Managed Agents applies prompt caching without being asked.